**I run a small data team and we've spent ages defining our metrics in Omni. If we connect Omni Analytics to Claude, does Claude actually get those definitions?**

Yes, according to Omni's Claude Marketplace listing. Connecting to Omni brings the metrics, context and permissions that your data team manages directly into Claude. Omni puts it this way: "Your Omni semantic model becomes Claude's knowledge of your data." The semantic model is the governed layer where those definitions live, so the work your team has already done becomes what Claude knows about your data. The stated purpose is to enable secure, governed and consistent analytics workflows across your organization.